Fatima looks after the Ubuntu computers in a municipal library's back office. Security patches already install overnight by themselves, and she wants Claude Desktop updates from her internal server to ride along with the same mechanism.

Her machines run the offline package of Claude Desktop on third-party (3P) for Linux, served from her own apt repository. That repository shouldn't be added to `unattended-upgrades`, because when one download fails, `unattended-upgrades` skips Ubuntu's security updates too.

The supported way is a separate daily job, run as root from a systemd timer or a management agent, that runs all four of these commands even if one fails:

```bash
dpkg --configure -a
apt-get update
apt-get install -y --only-upgrade -o DPkg::Lock::Timeout=600 -o APT::Keep-Downloaded-Packages=false claude-desktop
apt-get clean
```